Solidity Workbench is a plugin listed in the Claude marketplace, at claude.com/marketplace/plugins/solidity-workbench. Its listing describes it as "Solidity skills for coding agents." Solidity is the language in which the contracts that the plugin works on are written. The listing shows an Add to Claude link, and under "What's included" it names one skill, storage-optimizer.